**One conversation, turn by turn, as the Compliance API records it**

Priya, who works at a Claude Enterprise organization, plans a team offsite in claude.ai. Each step below shows where her chat's material lands in the `chat_messages` array returned by the Compliance API's Get chat messages endpoint, read with a key that has `read:compliance_user_data`.

**Turn 1.** Priya attaches a venue brochure as a PDF and a block of pasted text from an email. Both attachments are listed in her message's `files` array, as claude.ai stored them. Pasted text sits there with PDFs, images, spreadsheets and documents. The message's `created_at` is the moment she sent it.

**Turn 2.** The reply includes an agenda as an artifact (a versioned document) and a budget spreadsheet made through tool use. The agenda is in `artifacts` and the spreadsheet is in `generated_files`. This message's `created_at` is when Claude finished generating, so it does not tell you when the work began.

**Turn 3.** She asks for a longer lunch break and the agenda is revised. The new assistant message lists the same artifact `id` as turn 2 with a different `version_id`. To obtain both drafts, make two downloads, one per `version_id`; the shared `id` is not what the content endpoint takes.

**Turn 4.** Priya runs Claude's Research feature on travel options. The report may not be listed in `artifacts`. When it is missing there, its text is in the message's `content`.

**Turn 5.** The chat continues in a session in the cloud, where Claude gives her a file. The API still returns a single chat, and a file given this way can be listed in `files` on the assistant message. A tally of what Claude delivered therefore reads `generated_files` and also `files` on assistant messages.